**Web searches that never show up in the app's own traces**

Jonas built a news-briefing service in which Claude searches the web. His application exports its traces, but he finds no step for the searches.

A server tool such as `web_search`, or a tool from the Managed Agents prebuilt toolset such as `bash`, is run by the Claude API. Its OpenTelemetry span, `anthropic.tool_use <name>`, is an API span only: it is emitted on Anthropic's side and never passes through his process. API spans are in beta and available on the Claude API only.

To receive them, Jonas registers a destination once in the Console: his backend's OTLP (OpenTelemetry Protocol) HTTPS endpoint and auth header. On the Messages API, `anthropic.tool_use web_search` sits under the request's SERVER span, which joins his trace through the SDK's `traceparent` header. In a Managed Agents session, such a tool span sits under the turn span, `anthropic.session.turn`.